**RTMS for Zoom Meetings**

Zoom Meetings supports RTMS streams through a General App in Zoom Marketplace. Its start event is `meeting.rtms_started`, sent when the stream is ready, and its stop event is `meeting.rtms_stopped`, sent when the stream ends. The payload ID, the field that identifies the meeting, is `meeting_uuid`. These values are given in the product table of the RTMS webhooks reference in the partner-built Zoom plugin (anthropics/knowledge-work-plugins).